Legacy zero data retention, or Legacy ZDR, blocks an organization's App Attest app from calling Covered Models, the Claude models such as Claude Opus 5.6 and Claude Fable 5.2 that require 30-day retention. The iOS or macOS app's requests return a 400 error, even where the organization's Developer API keys can call those models under Legacy ZDR. Enabling 30-day retention for the app's workspace allows the requests. That setting applies to Developer API key requests in the workspace too.